At a public aquarium, an agent reviews months of water-quality logs tank by tank, keeping notes while old readings are cleared away. The developer is choosing Claude Opus 5.6 and asks whether anything will nudge it to record an odd reading before that reading disappears.

With the memory tool (`memory_20250818`) and context editing (beta, `context-management-2025-06-27`) in one request, there are two prompts to save. The memory tool tells Claude to save its progress as it works. The API also warns Claude to save important information as the context nears the clearing threshold.

The second prompt is missing on Claude Opus 5.6 and Claude Sonnet 5.6, where the API doesn't send the warning. The developer should run a session past the threshold and confirm that key readings reached the memory files. If something needed gets lost, `exclude_tools` protects that tool's results from clearing, though they keep using context.